**Q: It's my calendar, so Claude's answer in the Slack channel is visible only to me, isn't it?**

No, results stay visible in the channel. In Claude Tag (Claude in Slack), a task that uses your personal connectors, the tools on your own claude.ai account, posts its result to the channel thread, and everyone there can read it like any other work Claude does in a channel. To see every result before it posts, choose **Allow with review** when Claude asks to use your connectors. With **Allow**, Claude holds only results that its sensitive-content check flags. That check is a screen, not a guarantee, and it doesn't consider whether others in the channel have your access. On the Enterprise plan, an admin can require review of every result.